To lay out consumer and retail companies on a 2x2 matrix, a grid with two axes and four quadrants, an analyst can cross online presence with offline presence, or cross price point with product range. These are the two common pairs listed for Consumer/Retail in `references/frameworks.md`, the "Frameworks Reference" that belongs to the Market Researcher plugin's competitive-analysis skill in the Anthropic GitHub repository anthropics/financial-services.